**Q: I always assumed appending to a Python list was one indivisible step. So how did Claude explain the missing scraper results in the Cookbook memory tutorial?**

Claude's review did not share that assumption. In the Claude Cookbook memory tool tutorial (May 22, 2025), Claude Sonnet 4.6 (`claude-sonnet-4-6`) reviewed a multi-threaded Python web scraper that sometimes returned fewer results than expected. Its explanation was that `list.append()` is not atomic in all scenarios, where atomic means completing as a single step that cannot be interrupted. According to the review, when multiple threads call `append()` simultaneously, the internal list operations can interleave. The consequence it described is a lost update: one thread's append overwrites another's. The lists concerned were the scraper's shared `self.results` and `self.failed_urls`.